An Anthropic MCP tunnel requires certificates that carry particular extensions, so a CA and a server certificate have to be generated to match. OpenSSL does that work in the certificates step of the mcp-tunnels plugin's command. Earlier, as its first step, the same command confirms during preflight that Docker, Docker Compose and OpenSSL are present and that outbound connectivity works. The command is `/create-docker-mcp-tunnel`.